The `ClaudeModel(id:capabilities:)` initializer builds a model value for an ID that has no compiled-in constant in Claude for Foundation Models, the beta Swift package for using Claude through Apple's Foundation Models framework. The developer states what the model accepts, because the package deliberately offers no shorthand that guesses capabilities. In this example, where `auth` holds the credential, the model takes no sampling parameters and two effort levels:

```swift
let model = ClaudeModel(
  id: "claude-experimental-x",
  capabilities: .init(samplingParams: false, effortLevels: [.low, .high])
)
ClaudeLanguageModel(name: model, auth: auth)
```